An operations engineer deploys one coding agent to dozens of colleagues' laptops. Everyone runs an identical configuration, yet the cached prompt is reused poorly from person to person, because the system prompt contains details specific to each user.

For agents on Claude Code's preset system prompt, the Python Agent SDK's `SystemPromptPreset` has an optional boolean, `exclude_dynamic_sections`. It takes per-user context, such as the auto memory location, out of the system prompt and places it in the first user message. That improves prompt-cache reuse across users and machines.

```python
from claude_agent_sdk import ClaudeAgentOptions

options = ClaudeAgentOptions(
    system_prompt={
        "type": "preset",
        "preset": "claude_code",
        "exclude_dynamic_sections": True,
    },
)
```

The context is moved, not dropped, so it still arrives in the conversation. The `type` and `preset` fields remain required.